The `baseline/` folder of a hillclimb working directory records the starting-point eval run of a Claude-powered app. `results.jsonl` has one JSON object per (case, rep), where a rep is one repeated run of a case. `summary.json` is the per-variant header. Each `traces/<id>_rep<k>.json` file is a full transcript, one per rep. Every case gets traces, yet the analyzer that proposes changes receives only the train ones.

```
baseline/
  results.jsonl
  summary.json
  traces/
    <id>_rep<k>.json
```